**The commerce-trust-safety skill**

`commerce-trust-safety` is one of the skills in commerce-builder, a Claude Code plugin in the anthropics/commerce-agents GitHub repository. It lists the rules that the repository's reference shopping agent and merchant agent enforce in code, each with the module responsible. One group of rules is titled "Refuse in the result, and keep the surface fixed". It covers three matters: how a refusal is returned, how the tool list is set, and how the MCP servers bind to the network. The plugin that carries the skill installs with:

```bash
claude plugin marketplace add anthropics/commerce-agents
claude plugin install commerce-builder@claude-commerce-agents
```